Local startups can beat big tech companies by aggregating services, localizing them and building highly loyal customers among dense populations. That is the pattern Djay Lee said he had watched over the last couple of decades in Korea, Japan and the broader Asian market. Lee is co-founder of WRTN, a Claude customer profiled by Anthropic, and the pattern is the model for WRTN's role as an aggregator of consumer AI services.